**Zoom Video SDK Linux error codes 6001 to 6005 and 7001**

When the Zoom Video SDK for Linux reports a code from 6001 to 6005, the error concerns sharing. Code 6001 is `Session_Share_Error`, 6002 is `Session_Share_Module_Not_Ready` and 6003 is `Session_Share_You_Are_Not_Sharing`. Code 6004 is `Session_Share_Type_Is_Not_Support`, and 6005 is `Session_Share_Internal_Error`. Separately, 7001 means `Dont_Support_Multi_Stream_Video_User`. Per the Zoom plugin's reference (anthropics/knowledge-work-plugins), every one of these names takes the prefix `ZoomVideoSDKErrors_` and belongs to the enum `ZoomVideoSDKErrors`.

```cpp
ZoomVideoSDKErrors_Session_Share_You_Are_Not_Sharing = 6003,
ZoomVideoSDKErrors_Dont_Support_Multi_Stream_Video_User = 7001,
```